**`.mcp.json` in a Claude plugin**

`.mcp.json` sits at the root of a Claude plugin folder and references a remote MCP (Model Context Protocol) server by URL. The example below defines a server called `expenses`:

```json
{
  "mcpServers": {
    "expenses": {
      "type": "http",
      "url": "https://mcp.example.com/mcp"
    }
  }
}
```

Never put API keys or other secrets in `.mcp.json`. Every person who installs the plugin receives its files, including this one.